The model picker in a screenwriting workspace shows a small information card for each option, and the developer has to fill in the card for Claude Fable 5.2. She was going to copy the values from the Claude Opus 4.8 card and change the name.

Only some of those values carry over. Claude Fable 5.2 shares the 1M-token context window, the 128K-token max output (the synchronous Messages API limit) and the default effort of `high` on the Claude API. The rest must change. Its base price is $8 per million input tokens and $40 per million output tokens, against $5 and $25 for Claude Opus 4.8. Its adaptive thinking, where the model decides how much to think and the effort parameter steers it, is always on. Its reliable knowledge cutoff is June 2026, five months later than January 2026 for Claude Opus 4.8.